An integration that works with Claude sign-in today may need updating later, because endpoints, parameters, and behavior can all change. The feature is prerelease software, and production use might not be a good fit for it. A customer uses it under the Service Specific Terms and their agreement with Anthropic, for example the Commercial Terms of Service. Anthropic's name for this status is Beta Service.